`auto_raise.reverts_to` tells what happens when an automatic raise of a spend limit is reverted. In List Effective Spend Limits, the Claude API endpoint for Claude Enterprise organizations only, it has two types. Type `amount` means the member had a per-user limit before the raise, and the revert restores it. Type `inherited` means there was none for that period, so the revert removes the limit and any inherited limit applies again.

```json
{"reverts_to": {"amount": "50000", "type": "amount"}}
```